Every five minutes, a timer in a code migration tool posts "please continue" to Claude, which is converting a test suite and preparing a pull request. The developer added the timer out of fear that the agent would stop halfway.

When the job is defined as an outcome in Claude Managed Agents (beta), the timer can be deleted. Sending `user.define_outcome` with a rubric starts a loop in which the agent iterates, a separate grader scores the result, and the agent revises. The agent already knows to keep working until the outcome reaches a terminal result: `satisfied`, `max_iterations_reached`, `failed` or `interrupted`. Clients shouldn't send "keep going" prompts.

A mid-outcome `user.message` is for optional changes of direction. To confirm the job is alive, watch the event stream, where `span.outcome_evaluation_ongoing` arrives as a heartbeat while the grader runs and `span.outcome_evaluation_end` closes each iteration.